# Error codes in the Claude API's Organization reference

The Organization part of the Claude API defines five error codes. Each is paired with an HTTP status and with its own details object. The error's `details` field holds that object, and the object repeats the code in a field named `error_code`.

| HTTP status | `error_code` | Details object |
|---|---|---|
| 400 | `org_member_limit_exceeded` | `OrgMemberLimitExceededErrorDetails` |
| 403 | `api_key_requester_unconfirmed` | `APIKeyRequesterUnconfirmedErrorDetails` |
| 404 | `rbac_role_not_found` | `RBACRoleNotFoundErrorDetails` |
| 409 | `concurrent_membership_change` | `ConcurrentMembershipChangeErrorDetails` |
| 503 | `change_outcome_unknown` | `ChangeOutcomeUnknownErrorDetails` |

Two of the codes report a condition of the organization or of the ID supplied. `org_member_limit_exceeded` (400) is returned when the organization has reached the member limit that Anthropic set for it, and invites that are still pending count toward that limit. `rbac_role_not_found` (404) means that no RBAC Role, a role-based access control role, was found with the ID in the request.

Two others concern timing and partial completion. With `concurrent_membership_change` (409), some other change to the organization's members is in progress, and the caller should retry once that change completes. With `change_outcome_unknown` (503), the request's changes may have been saved only in part: some may have been saved and others not. The caller finishes the work by sending the same request again, and changes that were already saved aren't repeated.

The remaining code, `api_key_requester_unconfirmed` (403), concerns a refused change to an API key.